A contractor maintaining a retailer's admin tool notices that its table of Claude limits looks short. The tool asks for ten entries at a time and displays only the first response, so anything beyond those ten never appears.

The fix is to follow the cursor. When the `limit` query parameter truncates the result of the Claude API endpoint `GET /v1/organizations/rate_limits`, the response's `next_page` field holds a cursor for the next page. The cursor is opaque, so the tool passes it back as received, in the `page` query parameter:

```bash
curl -G https://api.anthropic.com/v1/organizations/rate_limits \
    --data-urlencode "limit=10" \
    --data-urlencode "page=$NEXT_PAGE" \
    -H 'anthropic-version: 2026-10-21' \
    -H "Authorization: Bearer $ANTHROPIC_API_KEY"
```

Here `$NEXT_PAGE` holds the previous response's `next_page` value. The tool repeats the call until `next_page` is `null`, which means that no entries remain.